Looking up a state's statute of limitations currently means that a hotline support specialist must "swivel over" to an internal information database and then come back to the survivor. Local resources require the same detour. William Bondurant, CTO of the Rape, Abuse & Incest National Network, wants the nearest shelter's address in a given city to appear without that delay, so that "The survivor doesn't wait." The tool intended to do this is RAINN's planned real-time search sidebar.